# Batch actions in the browser use tool

The browser use tool is a client toolset: a `browser_toolset_20260801` entry in the `tools` array of a Messages API request gives Claude member tools such as `left_click`, `type` and `key`, and your application's executor runs each call against its own browser. On supported models such as `claude-opus-5-5` and `claude-sonnet-5-5`, a single assistant turn can hold several member `tool_use` blocks. Such a turn is called a batch action.

A batch has the same response shape as parallel tool use, but it is executed differently. The blocks run in the order they appear, never concurrently. A search, for instance, may arrive as a click on the search box, then a typed query, then an Enter key press. The application answers with one `user` message holding one `tool_result` per `tool_use`, and each result carries `toolset_name`.

Failure is governed by a halt rule. The first call that fails gets your own error text, and execution stops there. Every call after it in the turn is answered with `is_error: true` and exactly this text:

```text
Not executed: an earlier action in this turn failed.
```

The computer use tool's batch contract applies to browser use as well, with two exceptions. One is that halt text. The other is the `content` of a successful result. For `new_tab`, `switch_tab`, `close_tab` and `list_tabs`, the content is a single `browser_state` block with neither text nor image. Any other member may add a `browser_state` block alongside its text or image; in the search example, the `key` result uses one to report the tab's new URL.

An executor that can handle just one call per round trip can opt out of batches. Setting `disable_parallel_tool_use` to `true` in `tool_choice` limits each turn to at most one member call, and the task then takes more round trips.